For working with e-signature documents through Claude, one marketplace plugin offers six tools whose names start with `document_`. Two of them have "send" in the name: `document_send_draft` and `document_send_reminder`. The other four are `document_create`, `document_list`, `document_get`, and `document_completed_pdf`. This set belongs to SignWell, a Model Context Protocol (MCP) server in the Claude marketplace that orchestrates SignWell's e-signature workflows.